A developer building a warehouse scheduling assistant checks her Enterprise Frontier Safeguards (EFS, in beta) application in Anthropic's Verification Portal and reads **Setup isn't open for this organization yet**. She takes it as a rejection and starts looking for a way to reapply.

The message actually means that she is approved, but this particular organization can't accept the terms. The next step is to click **Contact support**.

A rejection looks different. **Not eligible yet** means that Anthropic didn't approve the application, or that the approval ended. In that state, the page itself determines what to do. If it says when the company can apply again, the applicant waits until then and clicks **Apply again**. If it gives no such time, the applicant clicks **Contact support**.